**Q: I've looked all over admin settings. Where do I hook up Google Cloud for Claude Tag, and does it matter that our GCP project is run by another team?**

Open **Claude Tag** in the admin settings sidebar, go to the **Federated agent access** page (`claude.ai/admin-settings/claude-tag/federated-cloud-access`), and use its **Cloud roles** section. Connecting a Google Cloud identity there requires an organization Owner or an admin with full Claude Tag management permission.

A separate Google Cloud team is fine. Give them the values from Claude's admin settings, such as the issuer and subject prefix, along with the required pool and provider settings, and they can do the Google Cloud setup. The steps inside Claude's admin settings still need the Owner or Claude Tag admin.